Section 4 (Legal Entitlement) of the Claude for Financial Advisors Contributor License Agreement (CLA), v2.2, has the Contributor represent that they are legally entitled to grant the license. If an employer has rights to intellectual property the Contributor creates that includes the Contributions, the Contributor represents one of three things: they have permission to make Contributions on the employer's behalf, the employer has waived such rights for the Contributions, or the employer has executed a separate Corporate CLA with Anthropic.